`budget_tokens`, the parameter for a fixed thinking budget, is not part of adaptive thinking on the Claude API. With adaptive thinking, Claude decides for each request whether to think and for how long, so the developer sets no token budget. Code that sets `budget_tokens` has to be moved over by following the extended thinking migration. In a Python SDK call to `client.messages.create`, the adaptive setting contains only a type:

```python
thinking={"type": "adaptive"}
```